**New to this. The Claude Desktop config has "AWS SSO region" and "AWS SSO account ID". What do I type in each?**

For **AWS SSO region** (`inferenceBedrockSsoRegion`), enter your IAM Identity Center home region. This is a separate setting from `inferenceBedrockRegion`, which is the region of the Bedrock runtime endpoint. For **AWS SSO account ID** (`inferenceBedrockSsoAccountId`), enter the 12-digit ID of the AWS account that users are assigned in IAM Identity Center.

Both are string keys in Claude Desktop on 3P (third-party inference), available since version 1.6259.0, and both belong to in-app AWS sign-in. Check your provider before filling them in: if it is Bedrock Mantle, both values are ignored, since Mantle uses a bearer token instead.